**The timestamp looks far sooner than 30 days**

A developer who knows that code execution containers last 30 days from creation may be puzzled when a Claude API response shows a nearer time. With programmatic tool calling (Claude's code calling your tools, on `code_execution_20260120` or later), the returned timestamp is a rolling value that runs shorter and says nothing about the 30-day cutoff. It sits next to the sandbox's ID:

```json
"container": {
  "id": "container_xyz789",
  "expires_at": "2026-01-20T14:30:00Z"
}
```

The timestamp is `expires_at`, and the response field carrying both values is `container`.